**Five hosted servers and one local one**

PubMed, Clinical Trials, NPI Registry, ICD-10 Codes and CMS Coverage are available as hosted MCP (Model Context Protocol) servers, connected in `.mcp.json` and requiring no setup. A sixth server differs from these: `fhir` is bundled locally, runs on the machine of the person using it, and is explained in `servers/fhir/README.md`. This mix of five hosted servers and one local server comes with the Claude for Healthcare plugin in Anthropic's anthropics/healthcare repository.